Kenji builds web apps on a Windows laptop but keeps his projects in its Linux environment. Claude Desktop refuses to start a coding session there, although his company-issued Google credentials file works for other sessions.

His company uses Claude Models on Google Cloud (Anthropic managed), and Claude Desktop refuses Code sessions in Windows Subsystem for Linux (WSL) with a credentials file or gcloud sign-in. His admin has two ways forward.

One is in-app Google sign-in: in Claude Desktop 20.10192.0 or later, WSL Code sessions work when **Credential kind** is **Interactive sign-in** and **Google OAuth scopes** is left empty. Claude Code in the WSL distribution then gets Kenji's short-lived access token. An earlier version can refuse to start these sessions.

The other is a helper script, an executable on the device that prints a Google access token, used instead of the file or gcloud sign-in.